# Decision guide: which part of Claude Science fits the task

Claude Science is in beta on Pro, Max, Ultra, Team and Enterprise plans, and it adds research tools to Claude. The table matches common needs to what it offers.

| You need to | Do this in Claude Science |
|---|---|
| Pick the next experiment | Discuss your results with Claude, which checks papers and scientific databases, suggests hypotheses for you to refine, and designs the experiments with you. |
| Survey prior work or start the paper | Ask Claude to review the literature or draft the manuscript. |
| Fix a figure for publication | Click the part of the figure in question and tell Claude what to change. |
| Look through cell types, gene expression or proteins | Open an interactive viewer. |
| Run a large job where the data is | Have Claude work on your lab machine or cluster. |
| Run AlphaFold2, Boltz-2 or another model | Have Claude run it on your GPUs. |
| Find out how a result was made | View the code that produced it. |
| Continue in your own tools | Download the analysis as a Jupyter notebook. |
| Work with colleagues | Share an analysis, or write up the results together. |

## Which plugin

Two similarly named plugin offerings differ in scope. The **Claude Science** plugin suits any field of research. The **Claude Science: Life sciences** plugins are for multidisciplinary fields in biology, chemistry and clinical research. An astronomer or a geologist would use the **Claude Science** plugin, and a chemist is within the scope of the Life sciences plugins.